**One seat for both the Claude apps and Claude Code**

On a usage-based Claude Enterprise plan, a person who needs Claude Code along with Claude on web, desktop and mobile gets all of them through one seat, and there is no choice among seat types to make. Pricing is per user per month, with annual billing. Every new Enterprise plan follows this model unless the organization is HIPAA-ready. The seat type is called the Enterprise seat.